**Why a refund tool should take only an ID**

A refund tool that receives just the refund's ID, and finds the payee in your own records, leaves the agent no input field for naming who gets paid. The same thinking applies to the record of consent: the person who approves is the one whose answer fills it, and content sent by the agent is kept out. Both practices are the recommended design for a custom tool that performs a risky step in Claude Managed Agents (beta, header `managed-agents-2026-04-01`) when async tools let the agent call tools from scripts.